A bug report against a parking-garage signage tool says that a Claude API script behaves differently on a colleague's computer. To reproduce it, the maintainer wants the exact release of the terminal tool that the colleague has, and not whatever the ordinary install line would give him.

The install script for `ant`, the Claude API's command-line tool, accepts a version number. The plain form pipes the script into `sh`. Changing the end to `sh -s` plus a version installs that release:

```bash
curl -fsSL https://platform.claude.com/install/ant.sh | sh -s 2.24.0
```

Here `2.24.0` is an example. Available versions come from the GitHub releases page at github.com/anthropics/anthropic-cli/releases. The script works on macOS, Linux and Windows Subsystem for Linux (WSL), and `ant --version` checks the installation when it finishes.